Decisions about graders and inputs still have to be made when there is nothing for the user to click. Claude then keeps each question short and asks them singly while it builds the eval for the user's Claude app. This is the fallback in the `claude-api` skill's `/claude-api build-eval` workflow for settings such as headless runs, where the `AskUserQuestion` tool and its batched multiple-choice questions aren't available.